Two kinds of information appear together on "Model deprecations", a page in the Claude Platform documentation: each Claude model's lifecycle status and its retirement commitment. All Claude models are covered, and Claude Mythos 5 is one of them. For that model, which is limited to organizations verified through Anthropic's verification programs, the commitment is retirement not sooner than June 9, 2027, one year after its June 9, 2026 release. The wording sets the earliest possible retirement date, not a scheduled one.